**Claude Fable promotions: three offers that are easy to confuse**

**The Fable 5 weekly-limit promotion (ended).** Subscribers could once spend up to 50% of their weekly subscription limit on Claude Fable 5 at no extra cost. The promotion closed on July 19, 2026 at 11:59:59 PM PT. It covered Fable 5 alone, and Claude Fable 5.2 and Claude Fable 5.1 were never part of it.

**The one-time credit (July 2026).** When Fable 5 moved to usage credits in July 2026, eligible Pro subscribers and eligible standard seats on Team plans qualified for a one-time credit. Standard seats on seat-based Enterprise plans don't qualify. The credit was tied to the Fable 5 change only, and neither Fable 5.2 nor Fable 5.1 has an equivalent one-time credit.

**The Fable 5.2 launch offers (limited time).** For a limited period after the Fable 5.2 launch, subscribers on eligible paid plans get extra Fable usage.

**The rule underneath the offers.** On Pro plans and standard seats on Team plans, no Fable model is included in the plan's usage limits outside the Fable 5.2 launch offers. Fable 5.2, Fable 5.1, and Fable 5 all run from the start on usage credits, the pay-as-you-go way to pay for usage beyond what a plan includes.

A Pro subscriber who remembers using Fable 5 within the weekly limit before July 19, 2026 was using the first promotion. That subscriber, or someone on a standard Team seat, can keep using Fable 5 with usage credits or by upgrading to the Max or Ultra plan.